**Freeing quota and shutting down containers after a Managed Agents run**

When a Claude Managed Agents run is over, you typically want its container shut down, its resources no longer counted toward workspace quotas, and your default lists free of finished work. One action covers all three needs: archive the resource. Sessions, which are individual runs of an agent, can be archived. So can environments, the container templates that sessions use, and agents, the reusable configs that hold the model, system prompt and tools. An archived resource is marked as finished, and whatever live container it had is torn down.